**`Claude can't see checks or comments on`**

`Claude can't see checks or comments on` is a Claude Code message meaning that the code host's web API couldn't be used when the watch started. A watch is Claude's continuing work on a pull request, begun after `/ship`'s review or by `/steward`. Type `/ship terms` to look for the reason. If a cause is given, fix it and type `/steward` again with any arguments that you used earlier. A self-hosted GitLab or Bitbucket server may first need to be set up from a terminal. On a host of another kind, such as Gitea, you follow the checks and comments yourself.